Six kinds of evidence make a machine failure a safety matter. They are a seized or locked rotating part (spindle, chuck, bar feeder, conveyor); a guard or interlock that is defeated, bypassed or failed; stored energy (springs, counterweights, a loaded part, a raised axis); hydraulic or pneumatic pressure needing to be bled before work; an electrical fault (trip, burnt smell, exposed or damaged wiring); and a repeating fault that was earlier cleared by restarting instead of fixed. This list belongs to `breakdown-diagnosis`, a Claude for Manufacturing skill, where any one item means setting `safety_flagged: true` and writing the trigger and its evidence in `safety_reason`.